**No option to invite outside people to a Claude artifact?**

Team and Enterprise users who don't see the beta email invitation option should ask an Owner or Primary Owner. The controlling setting is "Email invitations outside your organization," under Organization settings > Artifacts, which Enterprise plans have off by default and Team plans have on. To permit invitations only to colleagues in the company's other organizations, an Owner on Enterprise can enable "Email invitations within your parent organization." A HIPAA-ready configuration blocks Owners and Primary Owners from enabling either one.